**Q: I went looking for a URL for the FHIR server in Claude for Healthcare and couldn't find one. Does that mean it runs on my own machine?**

Yes. In the Claude for Healthcare plugin, two MCP (Model Context Protocol) servers have no hosted URL: FHIR and Contracts Analyzer. The README of the anthropics/healthcare repository lists each of them as "bundled with the plugin (local stdio)", meaning they ship inside the plugin and run locally, communicating over standard input and output.

The plugin's other five servers work differently. CMS Coverage, ICD10 Codes, NPI Registry, Clinical Trials and PubMed are hosted, and each one is reached at its own URL.